A recipe testing service tried to clone its head agent by hand and list the clone as a helper, so that both would share instructions. The clone had its own `multiagent` block and couldn't be listed.

Claude Managed Agents (beta, header `managed-agents-2026-04-01`) doesn't let an agent with `multiagent` set appear in another agent's `subagents.predefined_agents` (agents for delegation) or `workflows.predefined_agents` (agents for dynamic workflows). No clone is needed, though, because an agent may list itself in either place with a `self` entry:

```json
{
  "multiagent": {
    "type": "multiagent_20261001",
    "subagents": {
      "type": "enabled",
      "predefined_agents": [{ "type": "self" }]
    }
  }
}
```

When the configuration is read back, the entry shows the agent's own `id` and `version` in place of `{"type": "self"}`. The `multiagent_20261001` type is unavailable on Amazon Bedrock.